Signing in from a remote SSH session, a container, a corporate VPN or a browser that blocks HTTPS→localhost can fail when a tool expects the browser to pass a token back over a loopback handshake. The QuickDesign CLI handles those environments with a second route. Its login page in the browser also shows the access token in a copy box, so the user copies it, pastes it into the terminal that is still waiting, and confirms with Enter. Both routes stay open at once; whichever completes first is used and the remaining one is cancelled cleanly. This is the manual paste fallback of `quickdesign login` in `@quickdesign/cli`.